**Our dependency bot wants to bump the Anthropic Python SDK from a 1.1 release to 1.2.0. We import types like `GetSkillResponse` all over. Safe to merge?**

Hold it until you've migrated. Python releases before 1.2.0 are typed to the response shapes of the `skills-2025-10-02` beta of the Claude Skills API, which had one type per operation, including `CreateSkillResponse` and `GetSkillResponse`. From 1.2.0, `client.beta.skills` stops sending that header and returns the same shapes as `client.skills`, using names such as `BetaSkill` and `BetaSkillVersion`.

Code that depends on the old types should stay on an earlier release until it is updated. Migrating is optional, and requests that send the header keep working. TypeScript projects face the same boundary at SDK 0.122.0.